When injected JavaScript refers to a message handler in a Zoom Virtual Agent iOS app and the handler never fires, two checks apply. One is timing, since the handlers and the `WKUserScript` should be registered before page load. The other is spelling, since the handler names and the references in the injected JS must be an exact match. Both appear under the heading "Message Handlers Not Triggering" in the iOS common-issues guide of the Zoom plugin for Claude, a partner-built plugin in Anthropic's knowledge-work-plugins repository.